# Worked example: Claude Code exports telemetry, but the app it launches doesn't

A developer has a local collector and a Python script, `app.py`, that is instrumented with OpenTelemetry. She wants telemetry from both Claude Code and the script. In her shell she enables export, then gives the OTLP exporter a protocol, an endpoint, and, because her collector requires authentication, a header:

```bash
export CLAUDE_CODE_ENABLE_TELEMETRY=1
export OTEL_METRICS_EXPORTER=otlp
export OTEL_EXPORTER_OTLP_PROTOCOL=grpc
export OTEL_EXPORTER_OTLP_ENDPOINT=http://localhost:4317
export OTEL_EXPORTER_OTLP_HEADERS="Authorization=Bearer your-token"
claude
```

Claude Code's metrics reach the collector. She then has Claude Code run `python app.py` through the Bash tool, and nothing from the script appears.

Suspecting an exporter failure, she restarts with `claude --debug-file <path>` and reads the log written there. It holds no `[3P telemetry]` errors, the label under which Claude Code reports failures from third-party exporters that a user configures. It does hold some `[Anthropic telemetry]` lines. She sets these aside, since they describe Anthropic's own separate operational telemetry and aren't a sign of trouble in her configuration.

The explanation is inheritance. Claude Code doesn't hand `OTEL_*` variables to its subprocesses, so the script never saw the endpoint or the header. Hooks, MCP servers, and language servers are in the same position as the Bash tool. She sets the values in the command itself:

```bash
OTEL_EXPORTER_OTLP_ENDPOINT=http://localhost:4317 \
OTEL_EXPORTER_OTLP_HEADERS="Authorization=Bearer your-token" \
python app.py
```

With the variables on the command line, the script has the endpoint and header for its own export.